The code-review skill in Anthropic's Engineering plugin (anthropics/knowledge-work-plugins) offers users three tips. The first is to provide context, with remarks like "This is a hot path" or "This handles PII", which helps focus the review. The second is to specify concerns: "Focus on security" narrows it. The third is to include tests, so that test coverage and quality are checked too.